**Q: What kinds of tasks is Outcomes in Claude Managed Agents actually good for? I don't want to bolt it onto everything.**

Use it when you can write down what good looks like before the agent starts. Outcomes, part of the Managed Agents beta, adds a second agent, the grader, which checks the writer agent's work against a rubric you supply and sends back gaps until the work passes or reaches your iteration cap. That loop needs a written standard.

The clearest fits are attention-to-detail tasks and exhaustive-coverage tasks. A cited research brief is both. In a Claude Cookbook example published May 3, 2026, the grader fetched every cited URL, searched each page for the quoted string, and scored coverage against a seven-item checklist.